The jurisdiction table is the core output of `cold-start-interview`, the setup skill for the employment-legal plugin in Anthropic's claude-for-legal repository. It has one row for each state or country in the company's footprint, meaning the places where it has employees. Three columns make up each row:

| Jurisdiction | Special rules | Auto-escalate |
|---|---|---|

The second column records rules particular to that place, and the third lists the matters that escalate automatically there.